**Where does Claude come into Major?**

Claude powers two parts of Major, the enterprise app-building platform listed on the Claude Marketplace. The first is Major's builder, and the second is Major's agents. In those roles Claude works with a company's data, its documents, and the systems that the company already uses. Major itself is the governed platform where employees build, ship, and run internal apps, workflows, and AI agents with IT in control, and its listing carries the label "Powered by Claude".